`claude.googleapis.com` has two jobs in Claude Models on Google Cloud (Anthropic managed), the Anthropic-run Claude API reached through a Google Cloud project. It serves the API, and it defines the IAM permissions for the product. Each project that makes calls has to have this service enabled, and calls fail in a project where it isn't. It is one of two services that such a project needs; the second is `anthropic-managed-claude.cloudpartnerservices.goog`.